A policy-tracking service for city planners has a helper agent that reports findings with links. The developer wants the lead agent to open those links and confirm the claims before writing its summary, but only the helper's configuration mentions web access.

In a Claude Managed Agents (beta) multiagent session, each agent runs with the tools from its own config. A lead that verifies sources itself therefore enables `web_fetch` and `web_search` explicitly in the `configs` list of its own `agent_toolset_20260401` entry. Its `default_config` is `{"permission_policy": {"type": "auto"}}`. In Python:

```python
lead = client.beta.agents.create(
    name="Research lead",
    model="claude-opus-5-6",
    tools=[{"type": "agent_toolset_20260401",
            "default_config": {"permission_policy": {"type": "auto"}},
            "configs": [{"name": n, "enabled": True}
                        for n in ("web_fetch", "web_search")]}],
)
```

The lead's `multiagent` block, omitted here, rosters the helper as usual.